The Advanced level of Anthropic's Prompt Engineering Interactive Tutorial, a course about prompting Claude in the anthropics/courses GitHub repository, includes the last two of its 9 numbered chapters. Chapter 8 is Avoiding Hallucinations. Chapter 9 is Building Complex Prompts, and its subtitle is Industry Use Cases. These chapters come after three Beginner chapters and four Intermediate ones.